**Our platform team won't let me apply anything to the cluster until they've read the YAML. Can I see what the Claude Platform MCP tunnel chart will create before installing it? I don't even have a values file yet.**

Yes to both. For the Anthropic Helm chart for MCP tunnels (research preview), first pull the default values:

```bash
helm show values \
  oci://us-docker.pkg.dev/anthropic-public-registry/charts/mcp-tunnel \
  --version 2.1.0 > values.yaml
```

Edit that file, then render the manifests for review:

```bash
helm template mcp-tunnel \
  oci://us-docker.pkg.dev/anthropic-public-registry/charts/mcp-tunnel \
  --version 2.1.0 \
  -n mcp-tunnel \
  -f values.yaml > rendered.yaml
```

Hand `rendered.yaml` to your reviewers. Both commands apply whether you deploy with programmatic access through Workload Identity Federation or provision the credentials manually.